# How to Build a Deck with `/law-student:flashcards --generate`

These steps cover the `--generate` mode of the flashcards skill in the `law-student` plugin, part of Anthropic's anthropics/claude-for-legal repository on GitHub.

**1. Know what loads first.** The skill reads `~/.claude/plugins/config/claude-for-legal/law-student/CLAUDE.md` for your current classes, weak subjects and outline locations. If a deck for the subject already exists, the skill loads that as well so the build is incremental, along with any material you supply.

**2. Name the subject.** A class name or a topic both work.

**3. Say what the cards should come from.** Give an outline path, give notes, or tell the skill to use the existing outline recorded in the plugin's CLAUDE.md.

**4. Set a card count if you want one.** The target is optional and defaults to 10-20 cards per session.

**5. Find the output.** Cards are written to `~/.claude/plugins/config/claude-for-legal/law-student/flashcards/[subject]/cards.md`, each in this shape:

```markdown
### Card [N]
**Q:** [question — one concept, one card]
**A:** [answer — the rule, one or two sentences]
**Source:** [outline section, casebook page, class note date]
**Bucket:** new
**Last reviewed:** —
**Next review:** [today's date]
**Notes:** [optional — distinctions, exceptions, traps]
```

The bucket is the group that tracks how well you know a card. A fresh card starts in `new`, with its next review set to the day it was made.

**6. Verify before memorizing.** The skill's citation check applies when cards come from model knowledge instead of material you pasted. In that case the rule, and any case or statute cited on the back, was generated by an AI model and has not been verified. Confirm it against your outline, your casebook or a research tool such as Westlaw or CourtListener. The skill's reason: "A wrong card drilled to mastery is worse than no card."